Arts charities draft funding applications with a tool that gathers programme details, passes budget tables to a helper agent and produces a document with a strict page limit. The developer has just pointed it at Claude Opus 5 after running it on an earlier Opus model, and wants to retune length and scope deliberately.

Anthropic's model-specific guide "Prompting Claude Opus 5" is the place to begin. It sets out differences from prior Opus models in response length and verbosity, user-facing progress updates, written deliverable length, task scope and over-verification, subagent control, and self-correction.

The page limit relates to written deliverable length, which the guide lists separately from response length and verbosity. The budget helper relates to subagent control. Keeping the tool to the requested application, without excess rechecking, relates to task scope and over-verification. The general techniques in "Prompting best practices" come afterwards.